Claude in Amazon Bedrock, also identified as `bedrock-mantle`, entered research preview on April 7, 2026. Its endpoint served the Messages API at this path:

```
/anthropic/v1/messages
```

Requests used the same shape as the first-party Claude API, and the service ran on AWS-managed infrastructure with zero operator access. At that date it was available in `us-east-1`, and customers requested access by contacting their Anthropic account executive.